An operations engineer, Leila, has collected her users' choices and now has to decide what the saved configuration file for her Claude Code plugin should contain, so that a person opening it can also understand it.

The plugin-dev example command `create-settings-command.md`, in Anthropic's claude-plugins-official repository, writes `.claude/my-plugin.local.md` from this template:

```markdown
---
enabled: <true if Yes, false if No>
validation_mode: <strict, standard, or lenient>
max_file_size: 1000000
notify_on_errors: true
---

# Plugin Configuration

Your plugin is configured with <mode> validation mode.

To modify settings, edit this file and restart Claude Code.
```

The YAML frontmatter holds four settings. `enabled` and `validation_mode` come from the user's answers, while `max_file_size` and `notify_on_errors` have values set in the template. The markdown body describes the configuration and explains how to change it.